**Running a multi-agent plan as a background script**

Some jobs need more agents than a single conversation can coordinate turn by turn, such as checking ten claims in a report against source files. Claude Code (v2.1.154 and later) handles these by moving the plan into code: Claude authors an entire orchestration program in JavaScript for the specific task, and the runtime runs it in the background. The handoff from Claude to the runtime is a call to the `Workflow` tool, with the script as its input. This feature is called a dynamic workflow.